**Q: We run Claude Code on Google Cloud's Agent Platform with a model older than Sonnet 4.5. Which MCP changes will cost us the prompt cache?**

Tool search, the feature that defers MCP tool definitions until they're needed, is unavailable on Agent Platform models earlier than Opus 4.5, Sonnet 4.5, and Haiku 4.5. There, and wherever tool search is off or unavailable, MCP tools load upfront into the cached part of the request.

Additions invalidate the cache: a server connecting, or a dynamic tool update adding tools. Deliberate removals do too, such as a deny rule that removes a tool or disabling its server in `/mcp`. A server that drops out without any action from you is different, since its definitions remain and the cache is kept.